`system` and `tools` are part of what Claude's preserved thinking expects to stay unchanged ahead of a replayed `thinking` block, so a deployment that alters either one is a change in every conversation already running. The release that makes a harness append-only (adding to history and never rewriting it) can be such a deployment. New versions go to new conversations. The exceptions that also reach running conversations are safety changes and the deletion of secrets, injected text or personal data.